Evidence suggesting that a drug caused an event can be one occurrence, if the event is uncommon and known to be strongly associated with drug exposure (angioedema, hepatic injury, Stevens-Johnson Syndrome). Tendon rupture illustrates a second type: one or more occurrences of an event not commonly associated with drug exposure but otherwise uncommon in the exposed population. A third is an aggregate analysis finding that trial events, such as known consequences of the underlying disease or events common regardless of drug therapy, are more frequent under treatment than in a concurrent or historical control group. Anthropic's clinical-trial-protocol skill quotes these in its FDA protocol template from 21 CFR 312.32(c)(1).